**Briefing: the Techpool plugin in the Claude marketplace**

Techpool is a plugin listed in the Claude marketplace at claude.com/marketplace/plugins/techpool. Its purpose is to make a company's Techpool field service operations available inside Claude, and it does so through the Techpool MCP connector.

*Scope.* The listing names seven areas of field service work that the plugin covers:

- missions
- schedules
- field work reports
- timesheets
- expenses
- invoices
- clients

*Contents.* Two components appear under the listing's "What's included" heading. The first is the connector, named Techpool, which connects to the address mcp.techpool.tech. The second is a skill whose name is written in lowercase, "techpool". The two names differ only in capitalization, so it helps to keep them apart: the capitalized entry is the connection, and the lowercase entry is the skill.

*Rollout.* Installation is described as a single administrative step. In the listing's words, "Your admin installs it once; every tech has it." A "tech" here is a technician. By that account, a company's admin performs one installation, and all of the company's technicians have the plugin afterward. The listing page carries an "Add to Claude" link, which opens in a new tab.